Five turns of a 100-page partnership agreement can sit in a single session, letting an in-house lawyer follow a negotiation's full arc, according to one customer of Claude's 1M context window. Cross-referencing a 400-page deposition transcript was another legal use, named by Eve, which said it uses 1M context by default for plaintiff attorneys' hardest problems. Anthropic quoted both when it made 1M context generally available for Claude Opus 4.6 and Claude Sonnet 4.6.